**`role` values for Claude Enterprise organizations on Create Invite**

For a Claude Enterprise organization, the `role` parameter of `POST /v1/organizations/invites` (the Claude API's Create Invite endpoint) accepts two values: `user` and `managed`. The `managed` role carries an extra requirement. Inviting with it needs the `write:rbac_groups` scope in addition to `write:members`. A body that invites someone with this role looks like this:

```json
{
  "email": "user@example.com",
  "role": "managed"
}
```